**Q: My parser for MCP sampling results expects `content` to always be one object. Safe assumption?**

It is not safe, so handle both shapes. In Model Context Protocol (MCP) Sampling, the result's `content` is either a single content block, such as one text response, or an array of one or more blocks, such as multiple tool uses or mixed content. A result has these fields:

- `role`: the message role, `"user"` or `"assistant"`.
- `content`: the block or array of blocks.
- `model`: the name of the model that generated the message.
- `stopReason`: why sampling stopped, if known.

An array can hold just one block, so check the type before reading it. Sampling is deprecated as of protocol version `2026-07-28`; existing implementations SHOULD migrate to direct LLM provider API integration.